A trailing slash looked untidy, so the builder of a brewery's tasting-notes generator removed it from the Microsoft address she registered with Anthropic. Her Azure service has been refused ever since with a `401` `authentication_error`.

Under Workload Identity Federation, a federation issuer is the record telling Anthropic which identity provider signs the tokens a workload exchanges for Claude API access. Its `issuer_url` must equal the Microsoft Entra token's `iss` claim exactly. A v2.0 token carries `https://login.microsoftonline.com/<TENANT_ID>/v2.0`. Her tokens are v1.0, which carry `https://sts.windows.net/<TENANT_ID>/`, slash included:

```json
{
  "issuer_url": "https://sts.windows.net/<TENANT_ID>/",
  "jwks": { "type": "discovery" }
}
```

The `jwks` setting can remain on discovery. Both URLs share the same JWKS, the set of public signing keys, so discovery mode works with either one. Shared keys do not make the URLs interchangeable: the registered one has to be copied from the decoded `iss`.